**Q: Which beta header values should my gateway expect from Claude Code, and can developers stop it from sending all of them?**

The `anthropic-beta` values, which name the capabilities a request uses, vary by connection method. With the Anthropic Messages format (`ANTHROPIC_BASE_URL` pointed at the gateway), Claude Code sends the full set, unless the developer sets `CLAUDE_CODE_DISABLE_EXPERIMENTAL_BETAS`. With the Amazon Bedrock format or the format of Google Cloud's Agent Platform, Claude Code sends the subset that Bedrock and Agent Platform accept. Signing in to a Claude apps gateway, Anthropic's self-hosted gateway, produces that same subset. So a gateway that exposes the Messages format should be ready for every value unless its developers have set that variable.